**Avoiding loopholes in author conditions**

Pull requests with several authors can slip past a poorly chosen Claude Approvals condition in two ways. A relaxation that triggers on a single listed author also relaxes review of other people's commits, so a condition that lightens the requirement should begin with `ALL pr/authors`. A tightening that needs every author to be listed turns off once an unlisted author joins, so a condition that raises the requirement should begin with `ANY pr/authors`. The fact `pr/approved_by` takes one of these words too, except in the empty-list test `"pr/approved_by = empty"`, which has neither.

```yaml
if: "ANY pr/authors = acme/interns"    # for a stricter verdict
```